Nadia, a nonprofit director, reads the first piece Claude has drafted for her board proposal. One paragraph runs long, and her instinct is to open the document and cut it herself.

The doc-coauthoring skill asks her to do something different. In this workflow for Claude, published in Anthropic's anthropics/skills GitHub repository, there is a key instruction that Claude is to include when drafting the first section: instead of editing the doc directly, the user is asked to indicate what to change. The stated reason is that this helps Claude learn the user's style for future sections.

The skill gives two sample requests: "Remove the X bullet - already covered by Y" and "Make the third paragraph more concise". Following the note, Nadia would tell Claude which paragraph to tighten and leave the edit to Claude.